**Q: We use `export-ignore` for our test fixtures and a Git LFS filter at the repo root. Neither touches the plugin itself, so I assume the Claude plugin directory doesn't care?**

Both will stop validation. The developer portal applies two `.gitattributes` rules with different reach:

- `export-ignore` and `export-subst` must stay out of every `.gitattributes` file in the repository.
- `filter`, Git LFS included, and other attributes that rewrite file contents must stay out of `.gitattributes` files at the repository root, above the plugin folder, and inside it.

The plugin folder is the one containing `.claude-plugin/plugin.json`. Your `export-ignore` breaks the first rule wherever it is declared, and a root-level LFS filter breaks the second. The form then shows **Couldn’t validate that repository** with no findings, an error that file-name and plugin-path problems also produce.